Fast mode and the effort parameter both bear on how quickly a Claude model responds, but they exchange different things. Fast mode delivers up to 2.5x higher output speed, carries premium pricing, and works only on supported models. The effort parameter, which several Claude models support, trades intelligence for both speed and cost.